A single tool call can be paid for at several points in a Claude API exchange. The tool's name, description and schema are sent as input in the `tools` parameter. The call itself takes up tokens as a `tool_use` content block in a response, and the same kind of block is billable when a request contains it. The tool's result takes up tokens as a `tool_result` content block in a request. Those three items, `tools`, `tool_use` and `tool_result`, are where tool use adds tokens.